Marta runs a small interior design studio from a Windows laptop, and her day is split between client emails, site-visit appointments, notes from supplier calls and an address book she never keeps tidy. She wondered whether the AI assistant she already uses could work with all of that directly.

The Claude marketplace lists a plugin for this called Spark. It connects Claude to a user's inbox so that Claude can read, draft, triage and act on email, calendars, meetings and contacts. The plugin links Claude to the Spark app on macOS or Windows, so Marta's Windows machine qualifies, as would a Mac. She adds it from the plugin's marketplace page with the "Add to Claude" button, which gives Claude access to her emails through Spark.